Omar maintains a tablet-and-phone app for restaurant orders. He has been looking at the iPhone layout next to his Claude conversation and now wants the iPad one. Later he wants the live picture gone without powering the device off.

Both actions start from the device's name at the top of the iOS Simulator pane in Claude Code Desktop, a public beta on macOS. Clicking the name opens a list of simulators showing each one's OS version and whether it's booted, and selecting one switches the pane to it. The same menu holds **Detach simulator**, which stops streaming the device without shutting it down and returns the pane to its **Attach simulator** state.

A detached device doesn't run indefinitely: Claude Code Desktop shuts down a simulator that it booted 10 minutes after the device is detached from its pane.